**Q: Claude API spans refuse to join our trace, even though the Go context goes into every Anthropic SDK call. What else could be missing?**

Check whether a propagator is registered. A propagator is the OpenTelemetry component that writes trace context into request headers, and OpenTelemetry for Go registers none by default. Without one, the Anthropic SDK sends no `traceparent` header, so the Claude API spans cannot join your trace. One line in your tracing setup addresses this cause:

```go
otel.SetTextMapPropagator(propagation.TraceContext{})
```

It goes alongside the tracer provider registration, `otel.SetTracerProvider(provider)`, which is a separate call. The imports are `go.opentelemetry.io/otel` and `go.opentelemetry.io/otel/propagation`.